# Two hostnames behind signing in with Claude

An app that signs people in with Claude talks to two hosts, and sorting the URLs by host makes the setup easier to remember.

**`identity.anthropic.com` describes the service.** It serves the discovery document, which lists the configuration values for sign-in, at `https://identity.anthropic.com/users/.well-known/openid-configuration`. The document's `issuer` is `https://identity.anthropic.com/users`. Its `jwks_uri` field points to `https://identity.anthropic.com/users/jwks.json`, where the signing keys are published. An app should fetch the keys from `jwks_uri` and avoid hardcoding them.

**`auth.claude.com` handles the requests.** The authorization endpoint is `https://auth.claude.com/oauth/authorize`, the token endpoint is `https://auth.claude.com/v1/oauth/token`, and the pushed authorization request (PAR) endpoint is `https://auth.claude.com/v1/oauth/par`. With PAR, the app sends its authorization parameters in a request body to the PAR endpoint, receives a `request_uri`, and places that value in the authorization URL.

One discovery value can look as though it rules PAR out: `request_uri_parameter_supported` is `false`. Its meaning is narrower. `auth.claude.com` doesn't fetch an authorization request from a URL that you host, and a `request_uri` returned by the PAR endpoint still works.

The discovery document might not list every endpoint that an app needs. In that case, take the URL from the endpoint list in the general OAuth endpoints and parameters reference.

These addresses belong to a Beta Service. Signing in with Claude is prerelease software, provided under your agreement with Anthropic (for example, the Commercial Terms of Service) and the Service Specific Terms. Endpoints, parameters, and behavior can change while the beta lasts, and the feature might not be suitable for production use.